Drafting a three-year security roadmap, an enterprise architect reads a list of recommended protections for AI agents and has two doubts. Can these things be bought or built now, and will the level she picks still be adequate later?

Anthropic's guide "Zero Trust for AI Agents" addresses both. Every capability it describes exists today, it says, but the tooling and adoption are still maturing. It also notes that its countermeasures depend on supporting infrastructure and services surrounding agentic deployments, so her plan has to cover more than the agents themselves.

On the second doubt, the guide calls this a fast-moving space and expects its three tiers to shift. Advanced, now aspirational for most organizations, is expected to become Enterprise standard as the space evolves. Enterprise, now the target for most organizations, is expected to become Foundation, the minimum viable security.